While checking a Google Cloud Storage bucket, a developer of a warehouse inventory assistant sees that encrypted objects from about a month ago are disappearing. He wrote no deletion script and wants to know what is removing them.

The bucket serves as customer-owned storage for Enterprise Frontier Safeguards (EFS), which is in beta. The objects are Sealed Safety Data: prompts, responses, and model reasoning, encrypted in Anthropic's format.

On Google Cloud Storage, the bucket's own lifecycle rules do the removal, in two stages. First, they delete each object of Sealed Safety Data after it is 28 days old. Then they permanently remove it at least a day later. The disappearance he noticed is expected behavior, and it comes from rules on his own bucket. When he documents the timeline, he lists deletion and permanent removal as two separate events.